**Q: How does the API decide that a request is "the same conversation" for sticky routing, and when does it expire?**

Sticky routing, in the Claude API's server-side fallback beta, sends later requests that set `fallbacks` directly to the fallback model that already answered. A request matches when it begins with the same `system`, `tools` and messages and names the same model. Changing the system prompt, the tool list, the opening messages or the requested model breaks the match.

The scope is a single workspace, so it doesn't carry over to another one. It lasts about 1 hour, measured from the most recent request that it served, not from the original fallback. It is also best effort, so the requested model can run again at any time.